**Are Verification Portal enrollment links mandatory for every user profile?**

*We've set up user profiles on the Claude API to identify each end customer's traffic. Do we now have to build the enrollment link flow too?*

No. An enrollment link exists so that an end customer can link their user profile to their own Anthropic organization in the Verification Portal and use an Anthropic program, such as the Cyber Verification Program, through your platform. There are two cases where you can leave the step out. One is that none of your end customers needs an Anthropic program through your platform. The other is that creating enrollment links isn't enabled for your organization.